**True or false: checking your grasp of Claude's effort parameter**

Effort, set with `output_config.effort` in the Messages API, controls how many tokens Claude spends on a response. Judge each statement before reading its answer.

**1. The default level on Claude Sonnet 4.6 is also the recommended one.**
False. Claude Sonnet 4.6 defaults to `high`, while `medium` is recommended as the best balance of speed, cost and performance for most applications, among them agentic coding, tool-heavy workflows and code generation. An explicit setting avoids unexpected latency.

**2. Claude Sonnet 5 has the same default in Claude Code as on the Claude API.**
True. Both use `high`, which suits complex reasoning, coding and agentic tasks where quality matters more than speed or cost. Above it, `xhigh` is for the hardest coding and agentic tasks, and `max` is for the absolute highest capability with unconstrained token spending.

**3. At `low` effort, Claude Opus 4.7 readily does more than the prompt requests.**
False. At lower levels it limits its work to what was asked. Claude Opus 4.7 respects effort levels more strictly than Claude Opus 4.6 does, especially at `low` and `medium`.

**4. Claude Sonnet 5.5 can change effort mid-conversation without losing the prompt cache.**
True, on supported platforms. A per-message `output_config` sets the new level and preserves the cache.

**5. That per-message change works in any thinking mode on Claude Sonnet 5.5.**
False. With `thinking: {"type": "between_tools"}`, the mode in which the model responds without thinking first, a per-message `output_config.effort` at a different level returns a 400 error. Adaptive thinking is required to vary effort from turn to turn.